Claude connectors, which link Claude to other services, cover fifteen everyday apps named in Anthropic's Claude changelog. In alphabetical order, the apps are AllTrails, Audible, Booking.com, Instacart, Intuit Credit Karma, Intuit TurboTax, Resy, Spotify, StubHub, Taskrabbit, Thumbtack, Tripadvisor, Uber, Uber Eats, and Viator. Anthropic describes this group as apps that people use outside work.